# Support reply: "My Claude web search fails, but my question is short"

**A developer writes:** We send the `web_search_20250305` tool to the Claude Messages API with several hundred entries in `allowed_domains`. The call raises no exception, the user's question is one line, and the search comes back with `request_too_large`. Is the query too long?

**Reply:** The query is probably fine. `request_too_large` refers to the search request being too big, and the usual cause is a long domain filter list such as yours. An overlong query has a code of its own, `query_too_long`. Start by trimming the list.

No exception appears because the Claude API answers with a 200 status when the web search tool hits an error. The failure sits inside the body, in the `web_search_tool_result` block, whose `content` then holds one error object where a list of results would normally be. A search over the use limit looks like this, and yours has the same structure with a different code:

```json
{"type": "web_search_tool_result", "tool_use_id": "srvtoolu_a93jad", "content": {"type": "web_search_tool_result_error", "error_code": "max_uses_exceeded"}}
```

While you are editing the handler, cover all six values that `error_code` can take:

| Code | What went wrong |
|---|---|
| `request_too_large` | The search request is too large, typically from a long domain filter list |
| `query_too_long` | The query is over the maximum length |
| `max_uses_exceeded` | The maximum number of web search tool uses was exceeded |
| `too_many_requests` | A rate limit was exceeded |
| `invalid_tool_input` | A search query parameter is invalid |
| `unavailable` | An internal error occurred |